**Q: Am I right that in the Claude API, changing someone's organization role and removing them from the organization use the same URL, just with different HTTP methods?**

Yes. Both operations act on `/v1/organizations/users/{user_id}`, and the method decides what happens:

```
POST   /v1/organizations/users/{user_id}
DELETE /v1/organizations/users/{user_id}
```

A `POST` request is Update User, which updates the member's organization role. A `DELETE` request is Remove User, which removes the member from the organization. The same path also answers `GET` (Get User), which retrieves the member by user ID. In all three calls, `{user_id}` stands for the ID of the member you are acting on.